**How many cases and repeat runs before a Claude API cost result can be trusted?**

There are two bars. For the production cutover, use the published standard: around fifty cases and at least five trials per configuration. For deciding whether to keep or revert a single cost change along the way, a smaller project eval is acceptable, provided you repeat the trials.

At either size, a swing of one case must never settle the decision. If a configuration passes one more or one fewer case than the last, run more trials, within the measurement budget you set, until the result clears the noise. That applies equally to a lucky improvement and an unlucky drop.